**Reading `"tool_use"` when an advisor call is still open**

A `stop_reason` of `"tool_use"` in the Claude Messages API can arrive while a call to the beta advisor tool (`advisor_20260301`) is still pending. This occurs when the executor, the faster model doing the task, called both the advisor and one of your client tools in the same turn. The response does not use `"pause_turn"` in that situation. Run your tool, send back the `tool_result` blocks, and the stronger advisor model is consulted at the start of that next request.